**A time limit for sessions that never count as idle**

Some Claude Code sessions don't count as idle, and on-demand runners need a backstop for them. The backstop is a cap on session length in minutes, set higher than the longest session you expect. In a self-hosted environment (public beta, Team and Enterprise plans), the `spawn-runner` hook applies it to all runners it starts through `--kill-session-after-min`, shown here with a 480-minute limit:

```bash
--kill-session-after-min 480
```